`theme(bg, font)` is a function of chartkit, the helper kit in the graphing skill of Anthropic's claude-tag-data-viz plugin. It sets matplotlib rcParams and returns resolved colors. The returned fields are `bg`, `dark`, `text`, `muted`, `grid`, `spine`, `accent`, `secondary`, `series` and `font_css`. Foreground colors are derived from the luminance of the background, which means a dark `bg` yields a correct dark chart. With chartkit imported as `ck`, a script calls it like this:

```python
c = ck.theme()                       # or theme(bg="#0f1419") for a dark surface
```